Typing "prepare my week" or "Monday prep" to Claude with the Common Room plugin installed is meant to start a briefing on the coming 7 days of external calls. The same holds for "what calls do I have this week", for "weekly prep brief", and for any other weekly planning request. These are the declared triggers of weekly-prep-brief, one of the skills in the partner-built Common Room plugin in anthropics/knowledge-work-plugins.